**Q: Our agent tidies up its history between calls by shortening and rewriting old turns, then resends everything, including the model's reasoning. Could that cause trouble on Claude Opus 5.6?**

Yes, it can. The reasoning you resend consists of thinking blocks, and the behavior to know about is called preserved thinking. On Claude Opus 5.6 (`claude-opus-5-6`), a request that sends thinking blocks back can return a 400 error if earlier turns of the conversation were edited. Your cleanup step combines both conditions: it rewrites previous turns, and it returns the thinking blocks. Adaptive thinking is always on for Claude Opus 5.6, with effort controlling its depth, so plan for thinking in your history handling. The "Preserved thinking" guide on Claude Platform explains why such edits can fail; read it before shipping the rewrite step.